How much the market pays per dollar of sales is shown by EV/Revenue, and how much it pays per dollar of earnings by EV/EBITDA, where EV is Enterprise Value (Market Cap ± Net Debt/Cash) and EBITDA is earnings before interest, tax, depreciation and amortization. Those two multiples sit beside Company, Market Cap, Enterprise Value and P/E Ratio to make six starting columns for a peer valuation table, with companies kept in the operating section's order. This layout comes from the comps-analysis skill in the market-researcher plugin of Anthropic's financial-services repository on GitHub.